**One notes file doing two jobs badly**

Everything a subtitle-translation agent remembers goes into a single Markdown file: which episodes are done, which checks failed, and stray remarks about character names. The developer's status script breaks whenever the wording of an entry changes.

Two kinds of state are mixed here, and Anthropic recommends a different format for each when Claude manages state on long tasks. Structured information, such as test results or task status, belongs in JSON or another structured format, because that makes the schema requirements explicit to Claude. General progress and context suit freeform, unstructured text, such as a `progress.txt` file.

```json
{ "id": 4, "name": "episode_04_timing", "status": "failing" }
```

```text
- Finished episodes 1 to 3
- Next: fix timing check on episode 4
```

He splits the file accordingly: status records go to JSON, and commentary stays in plain notes.